**Q: I need to confirm in TRES Finance that every acquisition is tracked and that our internal transfers pair up correctly. What should I export?**

Export Cost Basis Inventory (API type `COST_BASIS_INVENTORY`, category Cost Basis Reports). It gives a sub-transaction level view of how each acquisition builds the cost basis stack, in a single raw_data tab of 11 columns. Those columns include TX Hash, Sub TX Index, Acquisition Date, Quantity, Unit Cost, Total Cost, Is Taxable and Is Internal Transfer. Both of your checks appear among its use cases in the catalog of the `tres-report-advisor` skill in the TRES Finance plugin for Claude Code: verifying that all acquisitions are tracked, and auditing that internal transfers are paired correctly. The third listed use is tracking non-taxable inflows.